`userPluginMarketplacesEnabled` and `userPluginUploadsEnabled` were added to third-party (3P) deployments in Claude Desktop v1.37937.0 (2026-08-25). The first controls whether members can add their own plugin marketplaces, and the second controls whether they can upload their own plugins. When a key is off, the add options are hidden and adds are refused. Leaving the keys unset changes nothing.